An IT administrator is preparing workshop laptops so that attendees can try letting Claude operate a web browser, and he needs a list of what to install. The Browser Toolset Quickstart in anthropics/claude-quickstarts requires an Anthropic API key in `ANTHROPIC_API_KEY`, Python 3.10+ or Node.js 20+, and a Chromium binary. It also needs an Anthropic SDK that has the browser toolset helpers. In Python that is `anthropic` 2.0 or later, with the helpers in `anthropic.tools.browser`. In TypeScript it is `@anthropic-ai/sdk` 1.0 or later, with the helpers in `@anthropic-ai/sdk/helpers/beta/toolsets`. The files `requirements.txt` and `package.json` pin these SDKs, so the install steps bring them in:

```bash
cd browser-toolset/python
python -m venv .venv && source .venv/bin/activate
pip install -r requirements.txt
```

```bash
cd browser-toolset/typescript
npm install
```